**My self-paced `/loop` just stopped on its own. Bug?**

Probably not, if you're on Claude Code 2.1.319. That version changed self-paced `/loop` to end when a turn finishes without rescheduling. Previously, Claude Code scheduled a fallback wakeup in that situation, which kept the loop going even though the turn hadn't set up its next run. Now a turn that doesn't reschedule is the end of the loop.

To keep the old behavior with the fallback wakeup, set this environment variable:

```bash
CLAUDE_CODE_LOOP_KEEPALIVE=1
```